**Q: Can Claude Code's `/diff` pane show a version control system other than git?**

Yes, when a mod (a hooks-based Claude Code plugin) has a `vcs.detect` hook that names the system and a `vcs.diff` hook answers for it. The `diff` mod then reads the file rows from a stat-only answer and the hunks by path. With no hook's answer, it looks for git.

While the pane shows, it polls that copy's `revision` every 30 seconds and after each turn. An `unknown` answer appears as `Diff unavailable` with its reason. Invisible characters are dropped from an answer's names, label and reason.